Ravi is indexing financial reports and asks Claude to describe every passage in light of its whole report. He noticed that a long report gets sent again for each of its passages, and his job works through passages from all reports in shuffled order.

The Claude Cookbook contextual retrieval guide (September 13, 2024) calls this technique Contextual Embeddings and makes it practical with prompt caching in the Claude API. The key is to process all chunks from the same document sequentially:

1. The request for the first chunk writes the full document to the cache, at a small premium.
2. Requests for later chunks read the document from the cache, at a discount on those tokens. The price of a cache read differs by model.

Ravi should group his passages by report and put `"cache_control": {"type": "ephemeral"}` on the text block holding the report. The response fields `usage.cache_creation_input_tokens` and `usage.cache_read_input_tokens` show the writes and reads.